Access policies, audit logging and the keys that encrypt safety data are all in the customer's hands under one of Anthropic's enterprise guarantees. The storage for inputs and outputs belongs to the customer as well. Once inputs and outputs have been written there, they are promptly deleted elsewhere, so no copy stays with Anthropic or with the cloud provider. This arrangement is the zero data retention guarantee of Enterprise Frontier Safeguards.